**My auto-delete job for Claude Enterprise plugins looks at who uploaded the newest version. Is that enough, and what if some older version shows no creator?**

The newest version alone is not enough. A Plugins API delete also destroys versions that other people added, so read every page of `GET /v1/organizations/plugins/{plugin_id}/versions` and inspect each version's `created_by`. The Python SDK fetches further pages as you iterate:

```python
client = anthropic.Anthropic()

versions = client.organization.plugins.versions.list(
    "plugin_01Hq3vX8kZcN2mB7pR4tY9wL", limit=50
)

for version in versions:
    print(f"{version.id}: {version.created_by}")
```

Each version must show an `api_actor` with an `api_key_id` from one of your pipeline's keys. If any version fails, skip the automatic delete. A `created_by` of `null` counts as a failure. The plugin's own `created_by` needs the same check.